**Q: Most of our staff have never opened a terminal. What do they see if we use the in-app AWS sign-in for Claude Desktop, and how often will it bug them?**

They never need a terminal. With in-app AWS sign-in (the `inferenceBedrockSso*` keys) in Claude Desktop on 3P with Amazon Bedrock, first launch shows a **Sign in with AWS** page. The user approves in the browser, and the app closes the sign-in page.

The app prompts again, in-app, when the IAM Identity Center access portal session expires. That session defaults to 8 hours and is configurable up to 90 days. All four `inferenceBedrockSso*` keys must be set, since a partial set doesn't enable in-app sign-in. The AWS CLI isn't required.